**Permission error when Claude calls a Google API**

*Q: Claude got a permission error calling Cloud Storage through our Claude Tag Google Cloud identity connection. I assume my attribute condition is wrong, so should I rewrite it?*

Look elsewhere first. The attribute condition is the usual cause when your workload identity provider refuses Claude's token. A permission error on the API call points to one of these causes instead:

- The IAM role grant is missing.
- The grant exists but is too narrow. The bucket connectivity check, for example, needs `storage.buckets.get` on the bucket.
- A VPC Service Controls perimeter refused the call.

Review the roles held by the identity that makes the call, which is the service account if the connection names one and otherwise the federated identity. Then check whether the resource's project is inside a perimeter that restricts the API.